# Forum Thread: Can One Session Use a Different Inference Geography?

**Question.** We use Claude Managed Agents (beta) from TypeScript. Our agent has `model: {id: "claude-opus-5-6", effort: "high", inference_geo: "global"}`, and we start sessions with `agent: "agent_abc123"`. For one trial I want model requests served from `"us"`. Do I need a second agent?

**Accepted answer.** A second agent is unnecessary. `inference_geo` decides which geography serves model requests, takes `"us"` or `"global"`, and is honored in a per-session `model` override as well as on the agent. Replace the string with the override form when calling `client.beta.sessions.create`:

```typescript
agent: {
  type: "agent_with_overrides",
  id: "agent_abc123",
  model: { id: "claude-opus-5-6", inference_geo: "us", effort: "high" },
}
```

What you supply affects that session and nothing else. Besides `model`, the form can carry `system`, `tools`, `mcp_servers`, `skills` and a `version`, all optional.

**Follow-up.** Why repeat `effort`? The agent already has `high`.

**Reply.** An overridden `model` does not bring the agent's effort with it. Leave the field out and your trial runs at whatever `claude-opus-5-6` uses by default, so you might change more than geography. Whatever level the override names becomes the session's level.

**Another reader.** One more thing about your regular sessions: the plain string `"agent_abc123"` always picks up the newest version of the agent. To compare the trial against a fixed configuration, start the control session with `{type: "agent", id: "agent_abc123", version: 2}` and add `version: 2` to the override.